# How to run an autonomous bug-fixing agent with the Python Agent SDK

This recipe uses the Claude Agent SDK for Python to fix failing tests with no approval prompts for the tools that it lists.

1. Import `query`, `ClaudeAgentOptions` and `ResultMessage` from `claude_agent_sdk`.
2. Name the tools in `allowed_tools`. Listing a tool there auto-approves it with no prompting, which lets the agent run autonomously.
3. Pass `setting_sources=["project"]` to load CLAUDE.md, skills and hooks from the current directory.
4. Add limits. `max_turns=30` prevents a runaway session, and `effort="high"` asks for thorough reasoning on complex debugging.
5. Iterate with `async for` and detect the final result with `isinstance(message, ResultMessage)`.

```python
import asyncio
from claude_agent_sdk import query, ClaudeAgentOptions, ResultMessage


async def run_agent():
    session_id = None
    try:
        async for message in query(
            prompt="Find and fix the bug causing test failures in the auth module",
            options=ClaudeAgentOptions(
                allowed_tools=["Read", "Edit", "Bash", "Glob", "Grep"],
                setting_sources=["project"],
                max_turns=30,
                effort="high",
            ),
        ):
            if isinstance(message, ResultMessage):
                session_id = message.session_id
                if message.subtype == "error_max_turns":
                    print(f"Hit turn limit. Resume session {session_id} to continue.")
                if message.total_cost_usd is not None:
                    print(f"Cost: ${message.total_cost_usd:.4f}")
    except Exception as error:
        print(f"Session ended with an error: {error}")


asyncio.run(run_agent())
```

Saving `message.session_id` pays off when thirty turns are too few. The result then carries the subtype `error_max_turns`, and you can resume the session by its ID with a higher turn limit. The `is not None` test is needed because Python types `total_cost_usd` as optional. The try block is there because a single-shot `query()` call raises after it yields an error result.